Testers of Tomás's internal chat panel keep reporting that it has frozen. He built the panel on the Claude Agent SDK in TypeScript, and it shows a spinner until the agent finishes. A refactoring request can chain dozens of tool calls across many turns, so people stare at nothing and assume it crashed.

What Tomás is missing is streaming. The Agent SDK runs a loop in which Claude evaluates the prompt, calls tools such as `Read` or `Edit`, receives their results and repeats until the task is complete. For an interactive user interface, enabling streaming lets the application show live text and tool calls while that loop is still running. Once Tomás enables it, his panel can display Claude's words and each tool call as they happen, instead of staying blank until the final result arrives.